When a contract consists of a base agreement plus amendments, a reader may want the whole record of what changed over time or only the history of a single clause. Claude's Commercial Legal plugin answers the first need with a summary of all changes and the second with a provision trace for that clause. Both outputs come from the component called amendment-history.